A student mapping an open-source project has twenty boxes scattered across the screen and cannot tell the client code from the server code. The code map template of the playground skill, in Anthropic's Playground plugin (claude-plugins-official repository), arranges nodes by layer. A layer is a logical grouping of components, and each layer gets its own horizontal band defined by Y position, with consistent spacing. As an example, nodes at y 30-80 belong to the Client layer and nodes at y 130-180 to the Server layer. Filtering follows the same structure in two ways: nodes are shown or hidden by layer, and connections are shown or hidden by type. The student can therefore switch off a whole band or one kind of link.